`meeting.rtms_started` and `meeting.rtms_stopped` are the events to which a Zoom General App subscribes when it uses Realtime Media Streams (RTMS), Zoom's live media service. Two further events, `webinar.rtms_started` and `webinar.rtms_stopped`, are added only if the app uses webinars. The `zoom-rtms` skill in the partner-built Zoom plugin (anthropics/knowledge-work-plugins) lists all four, which are selected under Add Events by searching "rtms".

```
meeting.rtms_started
meeting.rtms_stopped
webinar.rtms_started    (if using webinars)
webinar.rtms_stopped    (if using webinars)
```